**Will the terminal show me what my coordinator tells its subagents?**

*My Managed Agents session is multiagent: one coordinator delegating to several subagents. I mostly care about the handoffs.*

For handoffs, the terminal is enough. The terminal view of `ant beta:sessions connect` follows the session's primary thread, and that thread includes the messages passing between the coordinator and its subagents in both directions.

That one thread is all it follows, though. When a handoff looks right but the result is wrong and you need the other threads, reconnect with the `ant` CLI's browser viewer, which follows every thread of a multiagent session:

```sh
ant beta:sessions connect <session-id> --web
```